`defer_loading`, used with tool search on the Claude API so that tool definitions load only when needed, is the form of deferral that stays valid when the tools are declared up front. Other input-trimming changes edit `system` or `tools`. Deployed into a conversation already in flight, such edits restart its prompt cache, and on Claude models that run the preserved-thinking check they leave invalid thinking blocks in its history. Where the harness allows, they should apply to new conversations only.